**Q: My filled-in commercial-legal CLAUDE.md is sitting in the plugin cache folder, not the config folder. Will the cold-start interview pick it up?**

Yes, provided two conditions hold. The cold-start-interview skill in anthropics/claude-for-legal has a migration step for a CLAUDE.md found at the cache path. The file must be populated, with no `[PLACEHOLDER]` markers, and there must be no such file at the config path. The skill then tells Claude to copy the file to the config path and show you what was migrated.

```
Cache:  ~/.claude/plugins/cache/claude-for-legal/commercial-legal/*/CLAUDE.md
Config: ~/.claude/plugins/config/claude-for-legal/commercial-legal/CLAUDE.md
```